# Field Guide: Three Cold Starts That Can Undo a Claude API Speedup

Some latency changes on the Claude API depend on cached work. When that work has to be redone, the request meant to be quicker waits instead. Three cases involve structured outputs and fast mode.

Structured outputs enforce a schema on Claude's reply. They fit cases where free text would arrive with a preamble or would need parsing. Fast mode is the paid speed option set through the request's `speed` field.

## 1. The schema has to compile

A schema that is new, or that has changed, incurs a one-time wait for compilation. The compiled form is cached, but only for a while after it was last used, so it does not last indefinitely through idle periods.

*Prevention:* hold the schemas and the tool set steady, and never build a schema per request.

## 2. The format changes partway through a conversation

The prompt cache lets requests reuse a prefix that was already processed. Switching the structured outputs format in the middle of a conversation invalidates it.

*Prevention:* pick the format before the first turn and keep it.

## 3. A 429 sends traffic back to standard speed

An application may respond to a 429 rate-limit error in fast mode by retrying at standard speed. If the two speeds do not share cached prefixes, that retry also meets a cold cache.

*Prevention:* confirm in Anthropic's current fast mode documentation whether prefixes are shared and how fast mode is rate-limited, then plan for 429s. The same reading should settle what fast mode speeds up, what its price multiplier applies to, and which features it cannot be combined with.